A string comparison keeps failing good output in an appliance retailer's warranty explainer. The expert's reference summary says "coverage ends after unauthorized repair," while the summary generated by Claude through the Claude API says "fixes by unapproved technicians void the warranty." The test sees almost no shared words.

Contextual embedding similarity is the evaluation metric for this situation. It works in two steps. First, create embeddings, which are vector representations, of both the generated summary and the reference summary. Second, calculate the similarity between the two embeddings, often using cosine similarity.

A higher similarity score indicates that the generated summary captures the semantic meaning and context of the reference, even if the exact wording differs. The retailer's developer still needs reference summaries to compare against, and can include this score in an empirical evaluation beside other metrics such as ROUGE and BLEU scores.